**Which ID goes where when fetching a memory version**

An ID that begins with `memver_` names a memory version, one entry in a memory's change history, while an ID that begins with `memstore_` names the memory store containing it. To fetch a version through the beta Retrieve a Memory Version endpoint of the Claude API, you supply both in the path `/v1/memory_stores/{memory_store_id}/memory_versions/{memory_version_id}`. The `memstore_...` value fills `memory_store_id`, and the `memver_...` value fills `memory_version_id`. The path has no slot for the memory's own ID.